A wholesale florist tracks its dawn ordering agent by counting sessions: one per day means all is well. On the days with no session, the developer has nothing to inspect and can't tell why.

Scheduled deployments in Claude Managed Agents (beta header `managed-agents-2026-04-01`) keep a record for this. Every trigger attempt, successful or not, writes a deployment run, whose ID starts with `drun_`. Because the record exists even when no session was created, failures can be audited independently of the session lifecycle.

A successful run carries the created `session_id`. A failed run carries an `error` whose `type` explains why session creation was rejected, for example `agent_archived_error` or `session_rate_limited_error`.

The florist's check should read runs instead of counting sessions. In the Python SDK that is `client.beta.deployment_runs.list(deployment_id=deployment.id)`, and over raw HTTP it is `GET /v1/deployment_runs?deployment_id=...`.